**I set `ENABLE_PROMPT_CACHING_1H=1` assuming it forces an hour everywhere in Claude Code, but my subagents still seem to get five minutes. Why?**

That variable requests the one-hour prompt cache time to live (TTL) for both buckets, the main conversation and everything else, but it doesn't force anything. It sits near the bottom of the precedence order and overrides only the defaults.

Claude Code takes the first control that matches, and these come earlier for a subagent's requests:

- `FORCE_PROMPT_CACHING_5M=1`
- the `CLAUDE_CODE_SUBAGENT_PROMPT_CACHE_TTL` environment variable
- the `subagentPromptCacheTtl` setting
- `cacheTtl` in the subagent's `experimental` frontmatter field

Check whether the first is set or any of the others says `5m`. For the main conversation, `FORCE_PROMPT_CACHING_5M=1`, `CLAUDE_CODE_PROMPT_CACHE_TTL`, and `promptCacheTtl` outrank it in the same way.